**Protection against careless plugins, not hostile ones**

Blocking writes to variables like `BASH_ENV` or `LD_PRELOAD` in Claude Code guards an organization's hook commands and tools against accidental re-pointing and against careless plugins. A hostile plugin is outside that protection: plugins a person installs have other ways to launch a process as that person, and `PATH` and the home variables also influence what a child runs. For these reasons the README of the `sec-default` mod, which applies the pin, describes it as a list and not a boundary.